When Claude does something unexpected while operating your desktop apps from Cowork or Claude Code, the in-app feedback button is a way to report it. Anthropic released this capability early on the reasoning that real-world usage makes it better. The capability in question is computer use, a beta feature of the Claude Desktop app on macOS and Windows for Pro, Max, and Ultra subscribers.